The Claude Console may have to be allowed in Google Workspace during account setup for Claude Models on Google Cloud (Anthropic managed). The person to ask is your Google Workspace or Cloud Identity administrator. The sign that you need that administrator's help is a Google page that displays the message "Access blocked" during setup.